"I never wrote that field," says the developer of a 3D-printing queue assistant, staring at a rejected request. His code uses an SDK convenience function to package tool answers, then adds a marker saying that a long print is still under way. The logged request shows a failure flag he didn't add.

The helper set `is_error` on the `tool_result` block, and his code added `status`, the field that async tools use. The Claude Messages API rejects any block with both, returning the 400 error `` `status` and `is_error` cannot be sent together ``. A value of `is_error: false` triggers it too.

When an SDK helper sets `is_error` and the block needs `status`, skip the helper and build the block directly:

```json
{
  "type": "tool_result",
  "tool_use_id": "toolu_print_1",
  "status": "running",
  "content": [{"type": "text", "text": "Print under way."}]
}
```